Viktor wrote a validator that rejects any storage identifier lacking a certain prefix. It worked until a sister team on Claude Platform on AWS submitted an S3 bucket ARN, which his check refused.

The submission can be valid. In a Workspace's `inference_data_privacy` (Claude API Create Workspace, `POST /v1/organizations/workspaces`, beta organization API, with `efs-2026-10-01` in `anthropic-beta`), an external storage setting is an object with `type: "external"` and `external_storage_id`. The External Storage ID normally starts with `estrg_`:

```json
{"type": "external", "external_storage_id": "estrg_..."}
```

Through Claude Platform on AWS, storage whose `provider_config.type` is `aws` has its bucket ARN as its ID instead, where `<partition>` is the partition of the bucket's region:

```json
{"type": "external", "external_storage_id": "arn:<partition>:s3:::<bucket_name>"}
```

Viktor updates the validator to accept both forms.